While adding a freelance translator to a publishing house's Anthropic organization, the production manager mistyped the email address. The invitation is still pending, and he wants it withdrawn before he sends a corrected one.

Delete Invite, part of the Invites endpoints in Anthropic's beta organization API, deletes a pending invite. The request names the invite by its ID in the path:

```
DELETE /v1/organizations/invites/{invite_id}
```

The operation is defined for pending invites, which is the state of the mistyped one. The path is shared with Get Invite, where the `GET` method retrieves the invite by ID, so the `DELETE` method is what makes this request a deletion. Afterward, the manager can invite the translator at the right address with Create Invite, which is `POST /v1/organizations/invites` and invites a user to join the organization by email.